Getting example long-running agent hooks into a project takes a copy, a permission change and a launch:

```bash
cp -r .claude/ /path/to/your/project/
chmod +x /path/to/your/project/.claude/hooks/*.sh
cd /path/to/your/project && claude
```

After `cp -r` places the folder, `chmod +x` marks every `.sh` file under `.claude/hooks/` as executable, and `claude` is then run from inside the project. These are the installation steps for the Claude Code config published by Anthropic in the GitHub repository anthropics/cwc-long-running-agents.